Reviewing a drawing of a token swap, a front-end engineer asks where the lines between the wallets and the contract are supposed to begin and end. The tres-tx-story skill in the TRES Finance plugin for Claude Code fixes those coordinates for its SVG diagram. Outflow arrows go from the left wallet to the contract, inflow arrows go from the contract to the right wallet, and the gas arrow points downward from the left wallet.

```
Outflow (left→centre): x1=136, x2=246   midpoint_x=191
Inflow (centre→right): x1=410, x2=504   midpoint_x=457
Gas (downward):        x1=x2=90, y1=node_centre_y+46
```

Here `node_centre_y` is the vertical centre of the wallet circles. The skill states that these x values are derived from the node edges and must not be adjusted, because they guarantee that labels always fall in the clear gap between nodes.